**Q: I'm new to the fraud-detection skill in anthropics/healthcare, and my reference download just broke halfway through. I also suspect I'll need a table it doesn't fetch yet. Which file am I supposed to open?**

A: Start with the skill's `REFERENCE-DATA.md`. It describes itself as the map for three situations: `scripts/fetch-reference.js` fails, a data source moves, or you need a table that isn't wired yet. Two other places hold the finer detail. The full ingest spec for each data source is the `SOURCES` definition inside `scripts/fetch-reference.js`, the script that downloads the reference tables and policy documents. Quirks in each data source's CSV files are recorded in `scripts/CLAUDE.md`.